**`.github/workflows/test-commands.yml`**

`.github/workflows/test-commands.yml` is a GitHub Actions workflow given in the testing-strategies reference of the command-development skill (plugin-dev plugin) for continuous testing of Claude Code slash commands. Triggered by `push` and `pull_request` and running on `ubuntu-latest`, it applies the structure and frontmatter validators to every command file and fails if any TODO is found.

```yaml
name: Test Commands

on: [push, pull_request]

jobs:
  test:
    runs-on: ubuntu-latest
    steps:
      - uses: actions/checkout@v2

      - name: Validate command structure
        run: |
          for cmd in .claude/commands/*.md; do
            echo "Testing: $cmd"
            ./scripts/validate-command.sh "$cmd"
          done

      - name: Validate frontmatter
        run: |
          for cmd in .claude/commands/*.md; do
            ./scripts/validate-frontmatter.sh "$cmd"
          done

      - name: Check for TODOs
        run: |
          if grep -r "TODO" .claude/commands/; then
            echo "ERROR: TODOs found in commands"
            exit 1
          fi
```